Claude Tag, which brings Claude into Slack, supports group DMs. A group DM is a Slack direct message among several people. Once Claude has been added to one, it works there, and the participants can give it a shared task without setting up a channel first. Being added is a condition: Claude Tag does its work only in a group DM that Claude is part of.